When everyone on a team works with AI separately, each person gets quicker at their individual tasks, yet what they learn or produce tends to stay hidden from colleagues. Personal speed goes up while team information fragments into silos. In Claude Academy's "Building effective human-agent teams" course, this pattern is compared to wearing a super suit on the job, and it goes by the name single-player AI, the counterpart to multiplayer AI.